The Synthflow connector in the Claude marketplace includes tools that act on voice agents themselves, meaning the AI agents that make and take phone calls in a user's Synthflow workspace. Three of its listed tools belong to this group:

```
create_agent
delete_agent
batch_update_agents_by_filter
```

As their names indicate, the first creates an agent, the second deletes one, and the third updates agents in a batch chosen by a filter.